**Why do some Python plugin uploads pass `files=[archive]` while others pass tuples? Is it only style?**

The difference is functional. With the Anthropic Python SDK and the Claude Enterprise Plugins API, `client.organization.plugins.create(...)` can take an open archive directly. Individual files need `(filename, file)` tuples, because a bare file object is sent under its base name and its path within the plugin is lost. A manifest sent as plain `plugin.json` is not found.

```python
client = anthropic.Anthropic()

with open("dist/sales-toolkit.zip", "rb") as archive:
    plugin = client.organization.plugins.create(
        files=[archive], release_notes="First release"
    )

with (
    open(".claude-plugin/plugin.json", "rb") as manifest,
    open("skills/account-research/SKILL.md", "rb") as skill_md,
):
    plugin = client.organization.plugins.create(
        files=[
            (".claude-plugin/plugin.json", manifest),
            ("skills/account-research/SKILL.md", skill_md),
        ],
        marketplace_id="marketplace_01Lp8uM5qS1yG6tV3aW4kQ7r",
    )
```

These are two alternative ways to create a plugin. `marketplace_id` is optional and names an organization-owned `manual` marketplace.